A backend developer named Tomasz is writing a maintenance script that switches a paused Claude API key back on before a nightly batch of invoices is processed. He wants the script to confirm that the change took effect, and his first draft simply waits ten seconds and hopes.

The Enable API Key endpoint in the Claude API's beta organization API, `POST /v1/organizations/api_keys/{api_key_id}/enable`, gives him a value to check. When it turns a disabled key back on, the key's `status` becomes `active`. The 200 response describes the key and includes that field:

```json
"status": "active"
```

Tomasz can drop the wait and read `status` from the response body. His script should allow for the exceptions: archived or expired keys can't be turned back on, and a disabled Admin API key can be re-enabled only in the Console.